**What a `+2` at the cursor means in Claude Code**

A count like `+2` next to a suggested command ending tells you that more commands match what you typed after a mid-prompt `/`. In that situation `Tab` brings up the list of matches, where the arrow keys and `Enter` select one. If just one command fits, the same key inserts it directly. Claude Code uses this ghost text display for mid-prompt command completion when it is not in fullscreen rendering.